A ticket reaches Elena, an Owner of her insurance company's Claude Enterprise organization: a front-end engineer cannot publish the team's React components to claude.ai for the first time, although his Claude Code version is current and his session is local.

The engineer is running `/design-sync`, which creates a Design System artifact. On Team and Enterprise plans, a first artifact of this kind requires **Design systems** to be turned on under **Organization settings > Artifacts** at claude.ai/admin-settings/artifacts. On Enterprise the setting is off by default, so Elena checks it first. If the organization uses custom roles, the **Design systems** capability is required as well. An Owner is the person to ask for either one.

Once Elena has made the change, the engineer starts a new Claude Code session and runs `/design-sync` again.